`private_key` holds the secret of a Claude Tag `oauth2_jwt_bearer` credential: an unencrypted RSA private key in PEM format. Three more `auth` fields are required next to it and `type`. `token_endpoint` is the HTTPS URL that exchanges the JSON Web Token (JWT), and it can't have an IP address, username, query, or fragment. `issuer` supplies the JWT's `iss` claim, and `audience` supplies its `aud` claim. These rules belong to the Claude Tag API, a beta for Claude Enterprise organizations only.